Checking a self-hosted Claude Managed Agents backup on Docker Compose happens beside the live stack, which stays up. From the stack's Compose directory, one command clears any earlier test database, creates a new one, decrypts the backup with `age` and restores it, and no server should ever be started on the result. Substitute your backup and key paths, but leave the container-provided `$POSTGRES_USER` and `$POSTGRES_DB` as written:

```bash
docker compose exec -T postgres sh -c 'psql -U "$POSTGRES_USER" -d postgres \
    -c "DROP DATABASE IF EXISTS ${POSTGRES_DB}_restored" -c "CREATE DATABASE ${POSTGRES_DB}_restored"' \
  && age -d -i cma-backup.agekey cma_server-<old-version>.dump.age \
  | docker compose exec -T postgres sh -c 'pg_restore -U "$POSTGRES_USER" -d "${POSTGRES_DB}_restored" --no-owner --exit-on-error'
```